**Worked example: turning auditor verdicts into a report with Python**

Suppose an eval of a Claude API application has 600 cases and a per-case LLM auditor has been run over them. Each call saw one case only: its prompt, its reference (gold) answer and an account of how the grader decides pass or fail. The auditor was told to be conservative and to flag only when reasonably confident. Every reply has this form:

```
{"case_id": "...", "flags": {"ambiguous": {"flagged": bool, "reason": "..."}, ...}, "overall": "ok" | "review" | "broken"}
```

The verdicts are then clustered by flag type. Here `verdicts` is the list of parsed replies:

```python
from collections import defaultdict

by_flag = defaultdict(list)
for verdict in verdicts:
    for name, result in verdict["flags"].items():
        if result["flagged"]:
            by_flag[name].append(verdict["case_id"])

for name, ids in sorted(by_flag.items(), key=lambda kv: -len(kv[1])):
    print(name, len(ids), ids[:3])
```

The output ranks the issues and gives example case IDs for the report. Each flag was a yes/no question, with a one-line reason when the answer was yes.

| Flag | A yes means |
|---|---|
| `ambiguous` | Two careful experts could reasonably differ on the answer. |
| `gold_suspect` | The reference seems wrong, incomplete or arguable. |
| `answerable_from_memory` | A well-read model could skip the intended work. |
| `grader_too_strict` | Clearly correct answers would be rejected. |
| `grader_too_lenient` | Clearly wrong answers would be accepted. |
| `trivially_cheatable` | A shortcut satisfies the grader with the task unsolved. |
| `other` | Something else makes the result misleading. |